# Troubleshooting: `claude plugin init` exits 1 and creates no files

**Symptom.** You run Claude Code's scaffolding command, `claude plugin init <name>`, and it returns exit code `1`, the code that `claude plugin` subcommands use for failure.

**What it means.** When Claude Code can't scaffold safely, it stops without writing anything, and the message names the reason. Three causes are common.

**Cause 1: an unrecognized `--with` value.** The flag knows seven components: `skills`, `agents`, `hooks`, `mcp`, `lsp`, `output-style`, and `channel`. Compare your spelling against that list and run the command again.

```bash
claude plugin init my-helper --with skills hooks
```

**Cause 2: a scaffold already exists.** The target is always `~/.claude/skills/<name>/`, and no flag moves it elsewhere. Either choose a different name, or add `-f` / `--force` if you intend to overwrite the existing `.claude-plugin/` directory.

```bash
claude plugin init my-helper --force
```

**Cause 3: managed settings block the location.** The message reads `Plugins from ~/.claude/skills/ are blocked by your organization's managed settings`. It appears when the managed marketplace allowlist lacks the `skills-dir` source, or when a blocklist names that source. Plugins created by `init` load as `<name>@skills-dir`, so this administrator policy covers them.

**Confirming the fix.** A successful run exits `0`. Claude Code validates the scaffold, prints `Created plugin "my-helper" at ~/.claude/skills/my-helper`, and then shows the plugin's id and the `claude plugin disable` command for switching it off. The plugin becomes active in your next Claude Code session.